Support, triage, sprint planning and reporting should all be off the founder's own desk by the end of the Launch stage, with processes and automation in place instead. On the product side, reliability has to hold in real production and not only in tested conditions, the infrastructure must be hardened, and security and compliance must be in order. These are the meanings that Anthropic's guide "The Founder's Playbook: Building an AI-Native Startup" gives to two exit criteria: operations without founder bottlenecks, and handling production workloads.